Saving a new note is only one of the things Claude asks of an agent's code on the Claude API. To list a folder's files or read one file's text, it sends `view`. To swap out some text within a file, it sends `str_replace`, and to add text at a particular line, `insert`. Removing a file or folder is `delete`, while moving one or changing its name is `rename`. Together with `create`, these make up the six commands of the memory tool, and the developer's code implements all of them.